Group spend limits are a control that Anthropic introduced on April 9, 2026 for organizations deploying Claude Cowork. They let admins set a budget for each team from the admin console. The limits are adjustable, so admins can change them as they learn what each team needs. Anthropic presented the feature as a way to keep costs predictable.